# Briefing for account managers: what offering ZDR commits the platform to

When a customer of our platform asks for zero data retention (ZDR) on Claude Platform in place of Enterprise Frontier Safeguards (EFS), these are the points to have ready.

**How does the customer get it?** That depends on what Anthropic told the platform. A platform that marks customers checks eligibility and marks the user profile, using the same mark as EFS under ZDR's own terms and workspace. A platform told that its customers apply to Anthropic directly gets no eligibility list and marks nobody, and it follows the process for letting end customers apply for ZDR. For EFS on that direct path, customers must hold their own bucket and key, and they review their own Safety Cases.

**Is a mark permanent approval?** No. Anthropic can decline or withdraw ZDR for a marked customer, and requests in the ZDR workspace might keep succeeding. Engineering therefore reads `programs.efs.status` on a schedule.

**Which readings end ZDR, and what happens to the mark?**

- `rejected`: ZDR stops, the mark is removed, and the customer is handled as a customer without EFS.
- `pending`, where the status had been `active`: ZDR stops.
- `active`, with the `data_retention_exemption` feature still `inactive` after more than a few minutes: ZDR stops and the mark is kept.

**Why keep the mark in the last case?** The mark is shared with EFS, and taking it off ends the customer's EFS approval. Don't request its removal as a tidy-up when only the `data_retention_exemption` feature is inactive.